**Q: How can my Claude Managed Agents agent use a non-MCP API that needs a key if the key never goes into its container?**

Move the authenticated call to your side. The pattern relies on your orchestrator, which is the process reading the session's SSE (server-sent events) stream:

1. Declare a custom tool on the agent.
2. The agent emits an `agent.custom_tool_use` event when it wants the tool.
3. If the call is allowed, the orchestrator executes it with its own credentials.
4. The orchestrator responds with a `user.custom_tool_result` event carrying the output.

The container never sees the API key, token or service-account credential. This works for CLIs too. In cloud environments, check first whether a vault `environment_variable` credential fits, since that is the first-class option there.